**Does a self-hosted Claude Managed Agents server write its data to a file on disk out of the box? I'm planning backups and can't find one.**

No. Where the server keeps its data depends on the `store.backend` setting (environment variable `CMA_STORE__BACKEND`), and its default is `memory`. That store is erased whenever the server restarts. The only other value is `postgres`, which is the one to use for anything that has to outlast a restart. In the server's YAML settings file:

```yaml
store:
  backend: postgres
```

Expect to supply more than that one line. PostgreSQL mode also requires `store.database_url`, and normally a server API key and a credentials encryption key as well.